**BAA coverage for Claude Desktop on two cloud providers**

Anthropic's BAA (Business Associate Agreement) doesn't cover Claude Desktop when the app uses Claude Platform on AWS or Claude Models on Google Cloud (Anthropic managed). Enabling HIPAA readiness does not change this: both providers remain outside the agreement for Claude Desktop. For that reason, PHI (protected health information) must be kept out of any Claude Desktop session that uses either provider.